An operations analyst at a company with several storefront labels is preparing a quarterly review. She needs to know how long parcels spend on the road and wants to check which brands are set up in the shipping account.

The Sendcloud plugin for Claude, listed in the Claude marketplace, includes tools for both questions. Two analytics tools cover transit times, one by carrier and one by shipping option:

```
analytics_analytics_get_carrier_transit_times
analytics_analytics_get_shipping_option_transit_times
```

Two brand tools get either all brands or one brand by its ID:

```
brands_brands_get_all_brands
brands_brands_get_brand_by_id
```

To use them, she connects her Sendcloud account to Claude and asks for what she needs. The listing says access follows her existing Sendcloud permissions.